Moving a deterministic backend job onto MCP when it ought to remain in REST is one error to avoid when planning how Claude or another MCP-capable client will use Zoom through tool calls. Another is regarding MCP as a substitute for all API design, and a third is overlooking auth requirements and the client's transport support. These three are the common mistakes named by `design-mcp-workflow`, a skill in the partner-built Zoom plugin hosted at anthropics/knowledge-work-plugins on GitHub.